**Escalation guide: when ZDR setup on Amazon Bedrock needs your Anthropic account team**

Zero data retention (ZDR) for end customers on Amazon Bedrock covers a whole AWS account. Near the end of setup, you check each model's `allowed_modes`, note the current retention mode, set the mode to `none` on each endpoint, and then test the models that the check missed. Several points along that path require the Anthropic account team.

| Situation | What to do with the retention mode | Role of the account team |
| --- | --- | --- |
| The account or a project was set up for Enterprise Frontier Safeguards | Hold off on any change | Ask them first |
| The account or project serves Claude Fable | Leave it alone, because `none` can block Claude Fable | Contact them instead of switching |
| The `bedrock-mantle` model check returns `allowed_modes` without `none` | Keep the existing value | Contact them instead of switching |
| With `none` set, a test request fails with a `ValidationException` about the retention mode | Put back the mode you noted earlier | Contact them after the rollback |
| All checks and tests passed | Keep `none` | Ask them to confirm that ZDR is on |

The fourth row works only if someone wrote down the previous mode before changing it, so treat that note as a required part of the procedure.

The last row is easy to skip, since nothing has gone wrong. A passing test doesn't replace the confirmation. Eligible end customers' traffic stays out of the ZDR account until the account team has said that ZDR is on, and until then no end customer should hear that ZDR applies to them.